The `prompt` field of a Claude Managed Agents memory store resource is optional text that gets injected into the system prompt. It steers how the agent uses the attached store: when to read, what to write and how to organize it. The "Agents that remember" workshop (Code with Claude 2026) calls it "the lever you'll iterate on" and suggests changing it, rerunning the memory-backed sessions and checking whether the file structure changes. The workshop's own value is:

```json
"prompt":"Track which CwC sessions I have attended, resource links I mention, and anything I flag to follow up on."
```